**`created_at` or `updated_at` for polling Safety Cases?**

*I only care about new cases from Anthropic, so filtering on creation time seems like the obvious choice.*

Use `updated_at`. In the Safety Cases API (beta, part of the Compliance API), a `created_at` filter has two gaps. First, it misses later changes: if a Safety Case closes after you first read it, or gets a Safety Notice (a message from Anthropic about the case), your poller won't see that. Second, even for your narrower goal it's unreliable, since a `created_at` filter can miss a new Safety Case. Store the largest `updated_at` you have read and send it as `updated_at[gte]` on the following run to pick up cases that opened, closed, or received a notice.